**Can't my MCP server just push unsolicited requests over the GET stream? I remember the spec permitting that.**

Your memory matches the 2025-11-25 Model Context Protocol specification. On the GET SSE stream of Streamable HTTP, the server MAY send JSON-RPC requests and notifications, and those SHOULD be unrelated to any concurrently running client request.

SEP-2260 (created 2026-02-16, Final) noted the weakness: that stream is entirely optional, so MCP server authors cannot rely on it for unsolicited requests. The proposal then narrowed the GET stream wording to notifications and pings, and said that `roots/list`, `sampling/createMessage` and `elicitation/create` MUST NOT be sent on standalone streams. Send those three only in association with a client request such as `tools/call`, and check the current specification for later changes.